Suppliers keep mailing invoices to the address that a bakery's bookkeeper, Hana, set up through Resend. At month's end she wants to see what has arrived, read the messages, and save the attached PDFs without opening each one by hand.

The Resend connector, listed in the Claude marketplace, works with incoming mail as well as outgoing mail. Under its Received Emails capability, it can list inbound emails and read them. It can also list the attachments on received emails and download them. Hana asks her AI agent in plain language to list the received emails, read the ones from her flour and dairy suppliers, list their attachments, and download the invoices. These four actions, two for messages and two for attachments, are what Resend lists for inbound mail.